# How to complete "Your Work Through the Lens"

"Your Work Through the Lens" is the exercise in the Creative Value Lens lesson of Claude Academy's course AI Fluency for Creative Work. The Creative Value Lens is a tool that names three kinds of value in creative work: Expression, Connection, and Distinctiveness. The exercise applies it to things you made yourself.

1. **Choose three pieces.** They should be real pieces of your own work.
2. **Rate each piece on all three dimensions.** Every piece gets a rating for Expression, one for Connection, and one for Distinctiveness.
3. **Explain each rating.** Give reasons that belong to that particular piece. A reason that describes the category the piece falls into, such as portraits or short stories in general, does not meet the instruction.
4. **Hunt for one mismatch.** Look for a place where what you value differs from what your audience or market values. The lesson treats such gaps in priorities as worth bringing to the surface and naming.
5. **Rehearse one trade-off.** Work through a case in which pushing one dimension harder would cost you another.

## Reflecting afterward

Two reflection questions close the lesson. The first asks which of your ratings was hardest to justify, and whether the difficulty was in the work or in your honesty about it. The second asks which of the three dimensions would hurt most if it changed without your noticing. Keeping your written reasons from step 3 nearby helps with the first question, since it refers back to those ratings.